**Choosing a Zoom Layers mode by use case**

For a podcast, talk show or classroom, participants appear on a canvas with their backgrounds removed; this is Team mode (`immersive` view, `person` cutout). A presentation or branded meeting calls for full-width video tiles, which is Presentation mode (`immersive` view, `rectangle` cutout). Branding, name tags and effects on one's own camera feed come from an off-screen-rendered overlay called Camera mode. Whichever is chosen, a sidebar app must coordinate the modes, and that app is the Controller. These four make up the modes of the Zoom Apps SDK Layers API, as the Zoom plugin in anthropics/knowledge-work-plugins documents them.